**Diagnostic note: a GitHub Actions job gets no identity token to exchange for Claude API access**

*Situation.* A workflow is being set up for Workload Identity Federation (WIF), in which a GitHub identity token is exchanged for a short-lived Anthropic access token. The job never obtains the GitHub token, so there is nothing to exchange.

*Check 1: the permission.* A job receives an identity token from GitHub only if it explicitly requests one. Look for `id-token: write` at the top of the workflow or on the job itself:

```yaml
permissions:
  id-token: write
  contents: read
```

*Check 2: the request.* The runner supplies two environment variables with distinct roles. `ACTIONS_ID_TOKEN_REQUEST_URL` is the address to call, and `ACTIONS_ID_TOKEN_REQUEST_TOKEN` goes in the `Authorization` header as a bearer credential. The audience travels as a query parameter, and the returned JSON Web Token (JWT) is written to a file. Compare your step with this command:

```bash
curl -sS -H "Authorization: Bearer $ACTIONS_ID_TOKEN_REQUEST_TOKEN" \
  "$ACTIONS_ID_TOKEN_REQUEST_URL&audience=https://api.anthropic.com" \
  | jq -r .value > /tmp/gha-jwt
```

*Check 3: who can make the fix.* Either correction means changing a workflow file, so it needs someone who can edit workflows in that repository and grant `id-token: write`. That access is one of the prerequisites for WIF with GitHub Actions.

*After the token arrives.* The exchange with Anthropic has prerequisites of its own. Someone needs permission in the Claude Console to create service accounts, federation issuers and federation rules for the organization. The setup also calls for the Anthropic organization ID, which appears on the Console's Organization page at `platform.claude.com/settings/organization`.